**On-call card: message thread error alerts**

Scope: services that call the Claude API's Messages API with the `thread` parameter (message threads, beta header `message-threads-2026-08-12`). A *create* request uploads the whole conversation. A *continue* request sends only new messages plus `previous_message_id`. To *replay* is to send the full conversation again in a new create request.

**First, read the code.** It is at `error.details.error_code` in the response body.

| Code | HTTP status | Action |
| --- | --- | --- |
| `thread_not_found` | 404 | The API can't continue this thread. Replay. |
| `thread_continue_in_flight` | 400 | A continue request from the same response `id` is still running, most often our own earlier attempt. Wait, then continue from its response `id`, or replay. |
| `thread_already_continued` | 400 | That `id` has had its one allowed continue. Use the thread's latest response `id`; if we never received that response, replay. |
| `thread_fingerprint_mismatch` | 400 | A fixed field changed. Restore it or start a new thread. |
| `thread_unsupported_request` | 400 | Remove the feature or send the full conversation without `thread`. |

`error.type` is too coarse for routing: the four 400 codes share `invalid_request_error`, and only the 404 has `not_found_error`.

**No code in the body?** Some 400 errors on threaded requests have no `error_code`. Check whether a continue request went out without `previous_message_id`, or with `system` or `tools` included. Both produce this result.

**Impact assessment.** All five coded errors are returned before the model runs. The rejected request consumed no tokens, the thread is as it was, and its expiry time has not moved, so a burst of these errors does not extend the thread's life. Pricing and rate limits are the same with threads as without them.